The `examples` argument of `format_prompt_template_for_synth_evals`, a Python helper in the Claude Cookbook notebook on synthetic test data, decides which of two meta-prompts gets filled in. A meta-prompt here is the prompt that asks Claude to write a test case for a prompt template. A non-empty `examples` list selects the version with an `<examples>` block. `None`, which is the default, or an empty list selects the version without examples.

```python
if examples:
    ...  # fills synth_test_data_prompt_template_with_example
else:
    ...  # fills synth_test_data_prompt_template_without_example
```